`https://claude.ai/oauth/mcp-oauth-client-metadata/confidential_client` is the client ID that Claude uses for Enterprise Managed Auth when two things hold: your authorization server uses Claude's Client ID Metadata Document, and it lists `private_key_jwt` in `token_endpoint_auth_methods_supported`. Accept this ID as well as the URL of the public document. Verify the signed client assertion with the keys at the `jwks_uri` in the `confidential_client` document. Enterprise Managed Auth connects users on Claude Team and Enterprise plans to an MCP connector without OAuth consent.